A front-end engineer for an online auction house is designing a waiting screen that appears before bidders enter an embedded Zoom call. She wants it to show whether the browser has already allowed the camera and microphone, has refused them, or has yet to ask.

The Zoom plugin, a partner-built Claude plugin in Anthropic's knowledge-work-plugins repository, includes a check for this in its "Web SDK Embedding" guide:

```javascript
async function checkPermissions() {
  const camera = await navigator.permissions.query({ name: 'camera' });
  const microphone = await navigator.permissions.query({ name: 'microphone' });
  
  return {
    camera: camera.state,      // 'granted', 'denied', 'prompt'
    microphone: microphone.state
  };
}
```

Each `navigator.permissions.query` call covers one device, named `'camera'` or `'microphone'`. The `state` value that comes back is `'granted'`, `'denied'` or `'prompt'`, and the function returns both states in one object.